Rosa administers a single virtual machine for an architecture firm. A colleague hands her a login-protected Model Context Protocol (MCP) server that speaks only plain HTTP on localhost and asks her to open its port to the staff.

Clients must reach a protected MCP server over HTTPS, so opening the plain HTTP port isn't the way. Rosa should put the server behind a reverse proxy or load balancer that terminates TLS and keeps the original `Host` header.

Her proxy will run on the same machine, so the MCP server should keep listening on localhost. Only its accepted hosts and origins change. This step matters because the MCP authorization tutorial's example servers (protocol revision 2026-07-28) reject requests with any `Host` header other than localhost until more hosts are configured.